# Briefing: Zoom meeting webhooks in the Zoom plugin's lifecycle example

**Context.** The partner-built Zoom plugin for Claude, kept in anthropics/knowledge-work-plugins, has a meeting-lifecycle example in its rest-api skill. For real-time events about a meeting's lifecycle, the example says to set up webhooks, and it refers readers to its Webhook Server Example, `webhook-server.md`, for the full implementation.

**Events about the meeting itself.** Five key events track the meeting record and its run:

- `meeting.created` fires when a meeting is created.
- `meeting.updated` fires when its details change.
- `meeting.deleted` fires when it is deleted.
- `meeting.started` fires when it begins.
- `meeting.ended` fires when it ends.

**Events about people and recordings.** `meeting.participant_joined` marks a participant joining and `meeting.participant_left` marks one leaving. `recording.completed` arrives once a cloud recording finishes processing.

**How the sample receives them.** The handler is an Express.js route that parses JSON, takes `event` and `payload` from the request body and branches on the event name. In outline:

```javascript
app.post('/webhook', express.json(), (req, res) => {
  const { event, payload } = req.body;

  switch (event) {
    case 'meeting.started':
      console.log(`Meeting started: ${payload.object.topic}`);
      break;

    // cases for 'meeting.ended' and 'recording.completed' follow the same shape

    default:
      console.log(`Unhandled event: ${event}`);
  }

  res.status(200).send();
});
```

**Point to remember.** The sample has cases for only three of the eight listed events. Anything else, such as `meeting.updated` or `meeting.participant_joined`, reaches the default case and is logged as unhandled. The `res.status(200).send()` call sits after the switch, so handled and unhandled events alike are acknowledged with a 200.